**Scripts that name a model without the picker**

Yusuf writes build automation for a mobile app team. His scripts launch Claude Code without anyone opening the `/model` picker, and he has pasted a long Amazon Bedrock ARN into each of them so that requests reach the team's Opus 4.7 profile.

He can name the model plainly instead. Claude Code's `modelOverrides` setting, which maps Anthropic model IDs to provider-specific strings, also applies when an Anthropic model ID arrives through the `--model` flag, the `ANTHROPIC_MODEL` environment variable, or an `ANTHROPIC_DEFAULT_*_MODEL` variable. With `claude-opus-4-7` mapped to the ARN in a settings file, this line is enough:

```bash
export ANTHROPIC_MODEL='claude-opus-4-7'
```

Before v2.1.200, `--model` and the variable values reached the provider as-is and skipped the override map, so his build machines need v2.1.200 or later. If managed settings set the `availableModels` allowlist, only managed overrides apply to these IDs.